Research Only Mode is option 1 of the clinical-trial-protocol skill in the anthropics/healthcare GitHub repository. In this mode the skill has Claude run only Steps 0-1: initializing the intervention and researching similar protocols. After Step 1 completes, Claude is to read the waypoint files (the skill's saved progress data), generate a formatted markdown summary and save it to `waypoints/research_summary.md`. It then displays a completion message with key findings and offers to continue with the full protocol or exit.